`max_tokens: 0`, set on a Messages API request, generated no output in Anthropic's October 20, 2026 test but did refresh a 5-minute prompt cache entry. Sent 4 minutes after a 10,000-token system prompt was cached, the request read the whole entry and wrote nothing. Another request 8 minutes after the original write still read all of it. The test ran three times each on Claude Fable 5.1, Claude Opus 5.5, Claude Sonnet 5.5, and Claude Haiku 5.5. When the refresh was omitted, the prefix was written again in all 12 trials.